Claude's memory, the feature that carries Claude's notes about a user from one chat into later ones, is not active for everyone. It may be off for a particular user, and one reason is that the user's institution has turned it off. Although memory is on by default on personal plans, a user should not assume it is running. Asking Claude in a chat to say whether its memory is turned off is one way to check.